**Wrapping a Claude API call in a named span in Java**

To place a Claude API call under a step of your own, such as `summarize_issues`, that step's OpenTelemetry span needs to be active while the Anthropic Java SDK call runs, and it needs to end even if the call throws. A try-with-resources block handles the first need through the `Scope` returned by `span.makeCurrent()`. A `finally` block handles the second through `span.end()`.

```java
Span span = tracer.spanBuilder("summarize_issues").startSpan();
try (Scope scope = span.makeCurrent()) {
    var message = client.messages().create(params, RequestOptions.builder().build());
} finally {
    span.end();
}
```